**Q: The clock on our token server runs about 20 seconds fast. Will Workload Identity Federation refuse our JWTs as issued in the future?**

A 20-second drift fits inside the tolerance. Anthropic allows a 30-second clock-skew leeway on three time claims: `exp`, `nbf`, and `iat`. Drift beyond that window is where exchanges begin to fail.

The underlying rules for a JWT exchanged for a Claude API access token through Workload Identity Federation are these. The `sub` (subject) claim must be present. The `iat` (issued-at) claim must be present and not in the future. The `exp` (expiry) claim must be present and in the future. A token whose `exp` is more than 30 seconds in the past gets a 401 `authentication_error`.